An on-demand compaction request on the Claude API can run in the background. This is the request in which an application sends the top-level `compaction` parameter and receives a signed compaction block summarizing the messages it sent. Anthropic described background operation when it announced the feature on September 14, 2026, in beta on select models.